**Making sense of the strings that name Claude models**

A new team member notices that Claude Opus 5.6 is `claude-opus-5-6` on the Claude API but `global.anthropic.claude-opus-5-6` on Amazon Bedrock (bedrock-runtime), then hears colleagues mention aliases and pinned snapshots. To learn how model IDs work, and how aliases and pinned snapshots work alongside them, the place to read is https://platform.claude.com/docs/en/about-claude/models/model-ids-and-versions. The page's title on Claude Platform is "Model IDs and versioning."